The `reviewer` agent is the owner of stage 4 in Harness Loop by Thinh Le, a plugin from the Claude marketplace for AI coding agents. The listing says to use it after implementation. It reviews the change set against five concerns: correctness, contract fidelity, duplication, convention drift and guardrail breaches, and it reports what it finds.